Higher AWS charges and a separate quota can follow when new Claude Desktop sessions on Amazon Bedrock start on a geographic profile like `eu.`. Version 18.19841.1, released on 2026-12-01, made that the starting point under these conditions: a third-party (3P) deployment using an API key or credential helper, no list of models configured, no saved model for the session, and a geographic profile that AWS lists. To stay on `global.`, an administrator puts `global.` IDs in `inferenceModels`.